Money is tight this quarter at Lena's landscaping business, and she wants to switch off an ad campaign to cut her bills. What she has not thought about is the phone ringing less often afterward.

Anthropic's small-business plugin covers this in the Change Playbook of its ad-manager skill, which tells Claude to state the expected loss alongside any saving. The playbook's illustration is that saving USD 1,400 by pausing a campaign also stops roughly 12 leads a month. Its reason is blunt: "An owner who only hears the saving will be angry in three weeks."

The loss belongs in the approval block, the short summary Claude shows before making a change. Its Net line gives the dollar change per month plus the expected effect on results, so Lena sees the money saved and the leads given up together before she says yes or no.